The launch-watcher agent belongs to the Product Counsel Plugin in Anthropic's claude-for-legal GitHub repository, where it is defined in `product-legal/agents/launch-watcher.md`. Its job is to monitor a launch tracker, either Jira or Linear, for upcoming launches that likely need legal review. The agent file states the problem it addresses directly: "Product counsel gets blindsided when a launch shows up two days before ship date with no legal review." The agent surfaces what is coming, filtered to the items that need a look.